A site reliability engineer runs a gateway server that people pass through to reach development machines. Nobody is supposed to work on the gateway itself. A teammate asks her to approve it in Claude Desktop "for pass-through only."

Claude Desktop has no such distinction. The `sshHostAllowlist` key in Claude Code's managed settings lists the hosts approved for SSH sessions, and the jump hosts that Desktop checks have to match it too. An entry can't be limited to jump-host use:

```json
{
  "sshHostAllowlist": ["*.devboxes.example.com", "bastion.example.com"]
}
```

With this list, users who sign in with a Claude account can start a Claude Code session on `bastion.example.com` as well as hop through it. She should list only jump hosts that she'd also let users run sessions on, so the decision is whether sessions on the gateway are acceptable.